**Q: Someone told me the Monte Carlo plugin for Claude comes with a tool for checking the connection. True? And are there other small utility tools?**

That's true: the tool is called testConnection. It is one of the last four entries in the tool list for the Monte Carlo MCP server, the integration in the Claude marketplace that links Claude to your data & AI observability platform. The other three are getDomains, getUser and getCurrentTime, whose names indicate that they retrieve domains, a user and the current time. These four sit beside the server's tools for alerts, tables, queries, lineage, monitors, use cases and dashboard widgets.